**Getting Claude Code self-hosted runner logs into a file**

*I ran `self-hosted-runner doctor` hoping to see recent logs, and it can't tail anything. Also, if I log to a file, do I lose console output?*

Set `--log-file <path>`, or `SELF_HOSTED_RUNNER_LOG_FILE`. It is unset by default, and `self-hosted-runner doctor` requires it to tail logs locally. Console output continues, because the flag mirrors runner logs to the file in addition to stdout and stderr. The file is created with `0600` permissions.

```bash
claude self-hosted-runner \
  --environment-secret-file /etc/claude/secret \
  --log-file /var/log/claude-runner.log
```

The runner is the process that executes Claude Code cloud sessions on your hosts in a self-hosted environment, which is in public beta on Team and Enterprise plans.